Pre-built Agent Skills and Custom Skills are the two kinds of Agent Skills on Claude Platform. The pre-built ones come from Anthropic and cover PowerPoint, Excel, Word and PDF files. Custom Skills are written by you and uploaded to your workspace. Either way, a skill is a reusable package of instructions, metadata and optional scripts, which Claude uses automatically when it is relevant to a task.